**What exactly gets scrubbed from the chat excerpt before the TRES plugin's feedback skill submits it?**

Four things. The `tres-request-skill-update` skill in the TRES Finance plugin for Claude Code tells Claude to run a redaction pass on every message before including it in the conversation excerpt sent to `save_ai_conversation_feedback`:

- Text matching `Bearer [A-Za-z0-9._\-]{20,}` is replaced with `Bearer [REDACTED]`.
- Standalone 64-character hex strings are replaced with `[REDACTED_HEX]`.
- File paths matching `/Users/<name>/` or `/home/<name>/` are replaced with `/Users/[REDACTED]/`.
- Any apparent BIP-39 mnemonic phrases, described as 12–24 dictionary words, are removed.

Both path patterns map to the same replacement, so a `/home/` path also comes out as `/Users/[REDACTED]/`. Mnemonic phrases are the one item with no placeholder specified.